The `handoffs/` directory in the legal-clinic plugin (Claude for Law School Clinics, in Anthropic's claude-for-legal GitHub repository) stores end-of-semester case handoff memos. It is divided into one folder per semester, and each semester folder holds one handoff memo for every active case. The layout looks like this:

```
handoffs/
├── _README.md
└── [YYYY-semester]/
    ├── _summary.md
    ├── [case-id].md
    └── ...
```